**A colleague already assigned Anthropic's app the Reader role by hand in the Azure portal, so the permission exists. Why does the Verification Portal still say “Couldn’t verify access” for our subscription? A role is a role, surely.**

How the role got there matters. If Anthropic's app received Reader through some route other than the Verification Portal's setup, with the Azure portal being one example, that assignment can be what's blocking verification while you link the subscription. Check for this when none of the causes that the Verification Portal lists applies.

The repair has two steps, in order. First remove the Reader role assignment that was made the other way. After that, rerun the second of the two commands that the Verification Portal gives you. The person who runs it needs to be an owner of the subscription.